A loop over `page.Items` sees only one page of a Claude API list, so entries on later pages are missed. In the Anthropic C# SDK, the two loops below differ in how much of the model list they cover, starting from the same `ModelListPage`:

```csharp
var page = await client.Models.List();

// One page only
foreach (var m in page.Items) { Console.WriteLine(m); }

// All pages
await foreach (var m in page.Paginate()) { Console.WriteLine(m); }
```

Code that needs the complete set of results uses `await foreach` with `page.Paginate()`.